**Picking imports for Claude API error handling in Java**

Handling a status in Java means importing from `com.anthropic.errors`. For client-side statuses, 400 raises `BadRequestException`, 401 `UnauthorizedException`, 403 `PermissionDeniedException`, 404 `NotFoundException`, 409 `ConflictException`, 413 `ContentTooLargeException`, 422 `UnprocessableEntityException` and 429 `RateLimitException`. On the server side, 504 gives `GatewayTimeoutException`, 529 gives `OverloadedException`, and any 5xx at all is caught by `InternalServerException`. Handling one error code takes that code's own class, and the spend-limit one comes from another package.

```java
import com.anthropic.errors.InternalServerException;
import com.anthropic.errors.RateLimitException;
import com.anthropic.models.EnforcedSpendLimitReachedException;
```